A coffee roaster's customers write in asking when their beans will arrive. A reviewer spots that the agent's order tool has no approval step and asks whether a customer could quote someone else's order number.

The setup follows the support-agent pattern for Claude Managed Agents (beta). The agent reaches the order API only through one custom tool, defined in Python:

```python
{
    "type": "custom",
    "name": "lookup_order",
    "description": "Look up one order by its ID. Returns the status, the items, and the delivery date.",
    "input_schema": {
        "type": "object",
        "properties": {
            "order_id": {
                "type": "string",
                "description": "The order ID from the ticket",
            },
        },
        "required": ["order_id"],
    },
}
```

With no policy set, the tool stays on `always_allow`, the default for custom tools, which passes every call to the application unchecked. That is acceptable for two reasons: the tool only reads, and the application checks its calls. The application holds the API key and confirms that the order belongs to the ticket's sender before answering.